# Handover memo: Compliance API rollout for our Claude Enterprise account

You are taking over an integration that reads and deletes content through the Compliance API. These notes cover who has to act at each stage.

**Enabling.** On Claude Enterprise, the primary owner turns on the Compliance API, and that one action covers every linked organization. Other arrangements assign the job differently: under Centralized Management it belongs to a parent organization owner, and in an eligible standalone Claude Console organization it belongs to an organization admin.

**The parent organization.** You won't find it in Claude Console, including when you create an Admin API key. That is by design. The parent exists to centralize identity across the linked organizations and carries no workloads. Claude Console displays only the Claude Console organizations linked beneath it.

**Getting a key.** The two key types come from different people and places:

1. A Compliance Access Key is created in claude.ai by the primary owner or an organization owner.
2. A Console Admin API key is created in Claude Console by an organization admin, for Activity Feed access.

Our integration works with content, so the request goes to an owner, not to a Console admin.

**Scopes to ask for.** A scope is a permission that the key carries. Content endpoints need `read:compliance_user_data`. Deletes need `delete:compliance_user_data` as well. Name both when you ask the owner to create the Compliance Access Key, because the read scope alone doesn't authorize deleting content.